Priority Tier changes the order in which the Claude API prioritizes requests, but it gives no exemption from regular rate limits. A request assigned to this legacy tier, which needs an existing capacity commitment, pulls from two pools at once: the Priority Tier capacity and the regular rate limits. Should servicing it exceed the rate limits, the API declines it.